**One default loop prompt everywhere, or one per project**

A default `/loop` prompt that follows you across Claude Code projects belongs in the user-level file, `~/.claude/loop.md`. It applies wherever a project hasn't defined its own. When one project needs different instructions, put them in that project's `.claude/loop.md`, which wins if both files are present, because Claude uses the first file it finds. With no file in either place, a `/loop` given no prompt runs Claude Code's built-in maintenance prompt.